Genspark built a multi-agent task automation system in which Claude acts as master coordinator for eight specialized AI models, according to Anthropic's article "Building AI agents for startups" (November 3, 2025). The company reached $36M in annual recurring revenue (ARR) within 45 days of launching its Super Agent platform, and its AI-powered search engine served over five million users. Anthropic said Genspark's AI slides feature turned five minutes of automated research into results equivalent to three hours of manual effort.